**Q: My filled-in ip-legal profile is still sitting in the plugin's cache folder. Do I have to move it by hand?**

No. The cold-start-interview skill of the ip-legal plugin (anthropics/claude-for-legal) includes a migration step. It applies when a populated CLAUDE.md, one with no `[PLACEHOLDER]` markers, exists at the old cache path but not at the config path:

```
old: ~/.claude/plugins/cache/claude-for-legal/ip-legal/*/CLAUDE.md
new: ~/.claude/plugins/config/claude-for-legal/ip-legal/CLAUDE.md
```

In that case Claude is told to copy the file to the config path and show you what was migrated. That CLAUDE.md is the practice profile, the record of how your practice does IP work.